Six standard `.env` keys cover the configuration of a Zoom Team Chat app: OAuth identity, OAuth token exchange, the callback URL, the target bot, webhook signature verification and a legacy verification path. In that order, the keys are `ZOOM_CLIENT_ID`, `ZOOM_CLIENT_SECRET`, `ZOOM_REDIRECT_URI`, `ZOOM_BOT_JID`, `ZOOM_SECRET_TOKEN` and `ZOOM_VERIFICATION_TOKEN`. This list comes from the team-chat skill of the Zoom plugin, a partner-built Claude plugin for planning, building and debugging Zoom integrations, published in Anthropic's knowledge-work-plugins repository on GitHub.